A partly filled memory store left in a Claude Managed Agents workspace can be the expected remainder of an interrupted curation job. It stays so that the work written before the stop can be inspected, and the Memory Stores API is the way to remove it when it is unneeded. The original store and the input sessions remain intact, as the job neither changes nor deletes them. This behavior belongs to dreams, a research-preview feature, when their `status` ends as `canceled` or `failed`.